A release manager at a payments startup watches the queue of proposed code changes grow faster than her senior engineers can read it. She wonders whether any team has shipped far more changes without having to undo more of them afterward.

Anthropic reported on that question in an article dated December 8, 2026, titled "Our PRs doubled every 45 days. Here's how code review kept up." A PR, or pull request, is a proposed code change submitted for review. The article described how Anthropic decides which changes need a human reviewer. By Anthropic's account, across the Claude Code CLI and the Claude apps, reverts (changes undone after they landed) fell by about two thirds while it landed more than seven times as many changes. Those figures are Anthropic's own and cover those products. For the release manager, the part to read is how Anthropic chooses the changes that go to a person.